The Claude Security plugin for Claude Code puts a team of agents to work on a codebase as security researchers. The agents map the architecture, build a threat model, hunt across every component, and independently verify each finding before it reaches the report. Fixing is a second, optional step: confirmed findings can be turned into suggested fixes, which arrive as targeted patch files. The user reviews those patches and applies them at a time of their choosing.